Placed in the `Messages` list, `SystemMessageParam` gives Claude a new system instruction partway through a conversation in the Anthropic C# SDK. Code on the beta path uses `BetaSystemMessageParam` for the same job. The top-level `System` value is sent again exactly as before. The entry goes right after a user message, either last or followed by an assistant turn.

```csharp
messages.Add(new UserMessageParam { Content = "Now review the calling code." });
messages.Add(new SystemMessageParam { Content = "From now on, include type annotations." });

var second = await client.Messages.Create(new MessageCreateParams
{
    Model = "claude-opus-5-6", MaxTokens = 1024, System = "You are a code reviewer.", Messages = messages,
});
```